**Questions and answers: the parts of the Claude Cookbook's LangChain RAG agent**

These answers apply to the Python tutorial "Claude RAG agents with LangChain v1", published March 14, 2024 with langchain 0.1.11 and langchain-anthropic 0.1.4. RAG stands for retrieval-augmented generation.

*What kind of agent does it build?* It builds a LangChain XML agent, a type made mainly to support Anthropic models. The tutorial passes over the typical ReAct format on the grounds that Anthropic models support it less well.

*What must exist before the agent can be created?* A prompt, an LLM and a list of tools are all needed.

*Where does the prompt come from?* LangChain hub offers a ready-made one for conversational XML agents, fetched after `from langchain import hub` with `prompt = hub.pull("hwchase17/xml-agent-convo")`.

*Which placeholders does that prompt contain?* There are four: `tools`, `chat_history`, `input` and `agent_scratchpad`. Of these, `chat_history` arrives as a partial variable whose value is an empty string.

*How is Claude connected?* The `ChatAnthropic` class makes the connection, and it requires a Claude API key:

```python
from langchain_anthropic import ChatAnthropic

llm = ChatAnthropic(
    ANTHROPIC_API_KEY=ANTHROPIC_API_KEY,
    model_name="claude-opus-5-5",
)
```

*Is there a faster option?* A comment in the tutorial's code suggests swapping "opus" for "sonnet" in `model_name` for speed.

*What happens to the finished `agent` object?* It goes into an `AgentExecutor` together with the original `tools` list, and the tutorial turns on `verbose`:

```python
from langchain.agents import AgentExecutor

agent_executor = AgentExecutor(agent=agent, tools=tools, verbose=True)
```